**Redrawing the screen versus clearing the transcript view in fullscreen**

Redrawing the screen in Claude Code's fullscreen mode has a keyboard shortcut, and for a stretch of releases that shortcut did something else. Starting in 2.1.260 it cleared the transcript view. The clearing behavior was withdrawn on September 22, 2026, when version 2.1.280 returned the keys to their earlier job of redrawing. The shortcut in question is `ctrl+l` / `cmd+k`.